Before a fitness-coaching app can suggest today's session, its Claude API agent spends its first turns loading the member's profile and last week's workouts. The opening is identical for every member, and each of those model calls adds its own wait for a first token.

Because these first tool calls are predictable, the application can prefetch them: run both lookups before the first model call and place the results in the first user turn. The calls that only requested the data disappear.

Prefetching has costs. The results add input tokens to every call that remains, and the first call may now think before producing its first output. The developer should measure the typical wait and the slow tail. Since members watch the screen for a reply, time to first visible output needs checking as well.